# Troubleshooting: `claude update` or `claude doctor` never finishes

**Applies to:** Claude Code versions before v2.1.214.

**Symptoms**

- `claude doctor` prints nothing and hangs.
- `claude update` prints `Checking for updates` and then hangs.
- The System diagnostics section of `/status` is blank.

**Cause**

Both commands read your shell configuration files to look for an outdated `claude` alias. The files they scan are:

- `~/.zshrc`, or `$ZDOTDIR/.zshrc` when `ZDOTDIR` is set
- `~/.bashrc`
- `~/.config/fish/config.fish`
- on macOS, whichever of `~/.bash_profile`, `~/.bash_login` and `~/.profile` exists first, in that order

Before v2.1.214, a directory sitting at one of these paths produced all three symptoms.

**Diagnosis**

List the candidate paths:

```bash
ls -ld ~/.zshrc ~/.bashrc ~/.bash_profile ~/.bash_login ~/.profile ~/.config/fish/config.fish
```

Look at how each line of output begins. A leading `d` identifies a directory. A line that says `No such file or directory` tells you that the path is empty, so you can rule it out as the cause.

**Fix**

Two remedies work: move the directory aside, or upgrade Claude Code to v2.1.214 or later. Don't try the upgrade with `claude update`, since that command hangs on the affected versions. Rerun the install script instead. On macOS and Linux, the command is:

```bash
curl -fsSL https://claude.ai/install.sh | bash
```